**Checking that a person's access is still valid after a Claude sign-in**

How can an app confirm, well after login, that someone's access through signing in with Claude (in beta) hasn't ended? It can obtain a current ID token. The mechanism is a refresh: a token request that includes the stored `refresh_token` and uses `refresh_token` as its `grant_type`. Developers who already handle refreshes for billing connections shouldn't carry those rules over, because they cover billing connections only and the sign-in refresh rules take their place.